About two months separated the notice from the planned cutoff: November 23, 2026 for the announcement and January 22, 2027 for retirement on the Claude API. Other platforms' dates have to be checked under Model deprecations. The schedule concerned both the dated ID `claude-opus-4-5-20251101` and the shorter `claude-opus-4-5`, which name Claude Opus 4.5. Claude Opus 5.5 was the recommended migration.